**`onUserActiveAudioChange`**

`onUserActiveAudioChange` is a callback of `IMeetingAudioCtrlEvent`, the audio listener interface in the Zoom Windows Meeting SDK. Its parameter is an `IList<unsigned int>*` holding the active audio users. The version in the partner-built Zoom plugin's architecture guide first checks the list for null and returns if there is none, then calls `GetCount()` and prints the result as the number of active speakers.

```cpp
void AudioEventListener::onUserActiveAudioChange(IList<unsigned int>* plstActiveAudioUser) {
    if (!plstActiveAudioUser) return;
    
    int count = plstActiveAudioUser->GetCount();
    std::cout << "[AUDIO] Active speakers: " << count << std::endl;
}
```